**During code review I spotted the string `managed-agents-2026-04-01` being sent with our Claude API requests. What does it buy us, and can I delete it as leftover cruft?**

Keep it if those requests use Claude Managed Agents. That string is a beta header value. Beta headers give you access to experimental Claude Platform features and new model capabilities before they become part of the standard API.

This particular value is the one Claude Managed Agents requires, including for its agent toolset, the built-in tools such as `bash`, `read` and `grep`. The toolset is in beta on every model, which means it hasn't yet entered the standard API, and the header is what opens it to your code.